**I'm curious how a presentation company like Tome ended up building a sales research tool on Claude. What pushed them in that direction?**

The shift came from looking at how customers spent their time. Sales and marketing teams used presentations heavily, but Tome realized that they spent even more time researching the information for those decks than building them. Ves Stoyanov, Head of AI at Tome, explained it in Anthropic's case study on the company: "As we dug deeper into their needs, we realized they spend more time researching what to include in the presentation rather than making the presentation itself." That finding moved Tome from presentation software toward sales enablement, with an AI sales assistant that uses Claude for account research.